**Making a service account a workspace admin from the command line**

To grant a service account admin rights in a workspace, obtain an `org:admin` OAuth access token (an Admin API key will not work), place it in the bearer header, and send the workspace's tagged ID in place of the `workspace_id` placeholder value:

```bash
curl https://api.anthropic.com/v1/organizations/service_accounts/$SERVICE_ACCOUNT_ID/workspaces \
    -H 'Content-Type: application/json' \
    -H 'anthropic-version: 2026-10-21' \
    -H "Authorization: Bearer $ANTHROPIC_API_KEY" \
    -d '{"workspace_id": "workspace_id", "workspace_role": "workspace_admin"}'
```

Here `$ANTHROPIC_API_KEY` holds the OAuth token. This curl command invokes the Claude API's beta method Add Workspace To Service Account.